# Annotated setup scripts: Anthropic SDK tracing for a TypeScript front service and a Go worker

These two scripts prepare applications that call Claude and have never used the OpenTelemetry SDK. The Anthropic SDK can emit OpenTelemetry spans, which are records of single operations. Each script first brings the Anthropic SDK to its latest version. It then installs the OpenTelemetry SDK with a console exporter, the component used to print spans.

**TypeScript front service**

```bash
npm install @anthropic-ai/sdk@latest
npm install @opentelemetry/api @opentelemetry/sdk-trace @opentelemetry/context-async-hooks @opentelemetry/core
```

The first line installs or upgrades the Anthropic SDK. The second brings in four packages under the `@opentelemetry` scope: `api`, `sdk-trace`, `context-async-hooks` and `core`.

**Go worker**

```bash
go get github.com/anthropics/anthropic-sdk-go/v2@latest
go get go.opentelemetry.io/otel/sdk go.opentelemetry.io/otel/exporters/stdout/stdouttrace
```

The Anthropic module path ends in `/v2`, followed by `@latest`. The second command fetches the OpenTelemetry SDK and `stdouttrace`, its stdout trace exporter.

**When to drop the second line.** The OpenTelemetry line is meant only for applications that don't use the OpenTelemetry SDK yet. If either service already has it, the script shrinks to the Anthropic SDK line, which applies in both cases.

**Adapting the first line.** A Python service would begin with `pip install --upgrade anthropic`, and a C# service with `dotnet add package Anthropic`. Their OpenTelemetry packages differ from the ones shown here.